**Splitting work between a cheap model and a strong one**

Nadia's support agent on the Claude API has one step that digs through long logs, and most tickets are routine. She wants to pay less for both.

A subagent, a separate model call handling one job and optionally on a cheaper model, fits the log step: it is self-contained with bulky intermediates. Skip it if the deciding model needs that intermediate context to judge well.

The advisor tool fits mostly routine cases with a few hard ones: a cheaper driver model consults a stronger one. It works poorly when no cheap signal gates the consult and the driver must spot hard cases itself.

In the August 2026 Claude Cookbook cost-optimization guide, Haiku subagents with Sonnet deciding cost about $0.019 per task but scored 9/10. Haiku with an Opus advisor, lacking a gating signal, cost $0.1266 and $0.0952 and scored 9/10 and 7/10.